**Q: If a scheduled task in Claude Code on the web hits a hiccup while it's starting, is that run just lost? I trigger some through the API and some with Run now.**

In most cases it gets another try. The Claude Code 2.1.345 notes, dated December 10, 2026, reported an improvement to three kinds of scheduled task runs in Claude Code on the web: one-time, Run now and API-triggered. Most of those runs that hit a temporary problem while starting are now retried instead of failing, and both of your triggers are on the list. The improvement covers most such runs, not all, and it concerns temporary problems at the starting stage.